Appendices & Disclosures occupy pages 35 and beyond in the equity research report template of Anthropic's initiating-coverage skill, found in the anthropics/financial-services repository. There are four appendices. Appendix A, Detailed Financial Model, is a reference to the Excel model. Appendix B, Management Bios, carries extended bios if the main text does not include them. Appendix C, Product Detail, adds product information if needed. Appendix D, Industry Data Sources, lists the sources used for the industry analysis.